A mid-conversation system message is an entry with role `system` appended to `messages[]` in a Claude API request:

```json
{"role": "system", "content": "Answer in French from now on."}
```

It changes the instructions while leaving the top-level system prompt, and therefore the prompt cache, untouched. No beta header is required. Supported models are Claude Opus 5, 5.6, 5.5 and 4.8; Claude Fable 5, 5.1 and 5.2; Claude Mythos 5, 5.1 and 5.2; Claude Sonnet 5.6 and 5.5; and Claude Haiku 5.5.